**Q: I assumed Anthropic hosts the files that Claude writes with the memory tool. Do they sit on Anthropic's servers?**

They don't. The memory tool on the Claude Developer Platform, the file-based feature that lets Claude keep information outside its context window, operates entirely client-side through tool calls. The memory directory is stored in the developer's infrastructure, and the developer manages the storage backend.

As Anthropic described it on September 29, 2025, this arrangement gives developers complete control over two decisions: where the data is stored and how it is persisted. Claude creates, reads, updates, and deletes memory files through tool calls, while the backend that holds them is the developer's responsibility.